A recipe-development assistant continues each message thread, an append-only stored conversation, from the last response's `id`. Deep into a long session, one response ends early with a summary, and the next call fails with a 404 error.

The thread reached its threshold compaction trigger. With this beta feature (headers `message-threads-2026-08-12` and `compact-2026-01-12`), the API writes a summary once input tokens hit the trigger and then stops. The response has `stop_reason` `"compaction"` and a `compaction` block, possibly next to others such as server tool blocks. Neither the response nor that request's messages are stored, which explains the 404.

The app should check each response for the block and read its `content`. A `null` value means there is no summary. Otherwise, start a new thread from the block. Thread compaction is available on the Claude API, Claude Platform on AWS, and Claude in Microsoft Foundry.